An engineer at a manufacturer runs a parts-manual search tool on Claude Platform on AWS. A friend who uses Claude Platform directly said that setup asks whether each organization serves employees or customers. The engineer goes through the post-approval steps twice and never sees such a question.

Nothing is broken. During setup of Enterprise Frontier Safeguards (EFS, in beta), the Verification Portal doesn't ask how the organization is used on two platforms: Claude Platform on AWS and Claude Models on Google Cloud (Anthropic managed). The portal is Anthropic's site for applying to programs.

On those platforms the setting comes from Anthropic. The engineer asks the company's account team, or contacts support at https://support.claude.com/en/articles/9015913-how-to-get-support, to set the organization to internal use or customer use. After that, the engineer continues with the EFS setup for Claude Platform on AWS.